`drun_` is the ID prefix of deployment runs in Claude Managed Agents (beta header `managed-agents-2026-04-01`). One such record is written for each trigger attempt of a deployment, whether the attempt succeeds or fails, so failures can be audited apart from the session lifecycle. On success the record includes the `session_id` of the session it created, and that session can be followed through the event stream or webhooks. On failure the record includes an `error`, and the error's `type` gives the reason session creation was rejected.